Halfway through planning a week of menus for a customer, a meal-kit company's recipe agent went quiet. An administrator had paused it in Claude Managed Agents after a risk detection flag, and a pause stops all of an agent's running sessions. The agent has since been fixed and resumed, and the developer wonders whether that half-finished conversation has to be started over.

A session stopped by a pause continues when it gets its next message after the resume. The developer's app can send a message to the same session, and the session carries on from there.

One thing does not come back. The pause ended the sandboxes of all the agent's sessions, including this one, and resuming the agent doesn't restore them.